**Q: My Zoom app already calls the List devices endpoint in Zoom Phone. I assume List Smartphones has its own separate scope that I'll have to add?**

It doesn't. Both endpoints are listed with the same granular OAuth scope in `granular-scopes.md`, the reference in the Zoom plugin from Anthropic's knowledge-work-plugins repository that maps Zoom API endpoints to scopes. List devices and List Smartphones each appear with these two variants:

```
phone:read:list_devices:admin
phone:read:list_devices:master
```

Fetching a single device is a different matter: the Get device details endpoint uses `phone:read:device:admin` or `phone:read:device:master`, not the `list_devices` scope.